Workloads in one Microsoft Entra tenant all draw on a single app registration that represents the Claude API audience, so their tokens can carry the same audience and the same tenant ID. An Anthropic federation rule that looks only at those two values cannot tell the intended workload from any other managed identity or service principal in the tenant, and it authorizes them all. What separates one caller from the rest in Workload Identity Federation is an identity claim: the object ID in `oid`, or the client ID in `azp` or `appid`.